**I'm nervous about letting Claude Code commit for me. Does it do anything to avoid committing files with keys in them?**

There is an instruction for that. In Claude Code 2.1.327, released November 17, 2026, commits were improved on newer models and in PowerShell so that Claude is told not to commit files that likely contain secrets. Note what kind of safeguard this is: it is guidance given to Claude about which files to leave out of a commit, and it concerns files that *likely* hold secrets. The change was described for those two cases, newer models and PowerShell. You can confirm that you have this release or a later one with `claude --version`.